A web developer named Chiara has a spreadsheet of her university's colors, fonts, gaps, and corner sizes, and she needs to know what shape Claude expects them in.

For a design system in Claude Desktop on third-party (3P), those values go in `tokens.json`. The example file sets `"version": 1` and has four parts. `color` contains `themes` and `tokens`. `type` contains `fonts`, `families`, and `groups`, and each group lists its `styles`. `spacing` and `radius` each contain `tokens`. A token has a name, a value, and a usage note, as in this excerpt:

```json
"color": {
  "themes": [{ "id": "light", "name": "Light" }],
  "tokens": [
    { "name": "brand", "value": "#0b5fff", "usage": "Main buttons." }
  ]
},
"radius": {
  "tokens": [{ "name": "radius-md", "value": "8px", "usage": "Cards." }]
}
```

Chiara should keep this structure, fill in her own values, and use each name only once.